**`anthropic.session.turn` (OpenTelemetry span)**

`anthropic.session.turn` is a span of kind `INTERNAL` that the Claude API emits for Managed Agents sessions. It represents a turn, which is the work an agent does on one session thread in response to a single trigger, a message for example. The turn begins at the moment the thread enters the `running` state, and it ends when the thread leaves that state.